**Bash viewing commands and the Edit tool in Claude Code**

The Edit tool in Claude Code accepts certain Bash commands in place of a separate Read. After Claude views a file with `cat`, `nl`, `bat`, `batcat`, `head`, `tail`, `sed -n 'X,Yp'`, `grep`, `egrep`, `fgrep`, or `rg`, it can edit that file. Each command must run on one file with no pipes or redirects. If the command printed none of the file's text, as happens when a search matches nothing, the read-before-edit check (the requirement to read a file before editing it) still applies.